Have the event stream open before the request goes out: that rule sets the first two statements of a TypeScript client that follows dynamic workflow runs in Claude Managed Agents (beta). The stream call is awaited, and then the `user.message` holding `task`, the request text, is sent.

```typescript
const stream = await client.beta.sessions.events.stream(session.id);
await client.beta.sessions.events.send(session.id, {
  events: [{ type: "user.message", content: [{ type: "text", text: task }] }],
});
```

A Python client keeps that order by placing its send within `with client.beta.sessions.events.stream(session.id) as stream:`, above `for event in stream:`.